Two students share a project that answers questions about campus housing. One asks a question right after creating the database object and hits an error. The other tries restoring from disk on a fresh machine and hits a different one.

Both errors come from the Python class `SummaryIndexedVectorDB` in the Claude Cookbook RAG (retrieval augmented generation) guide, published July 2, 2024. `search` refuses to run with no embeddings loaded:

```python
if not self.embeddings:
    raise ValueError("No data loaded in the vector database.")
```

`load_db()` refuses when the pickle file is missing:

```python
if not os.path.exists(self.db_path):
    raise ValueError(
        "Vector database file not found. Use load_data to create a new database."
    )
```

One call fixes both cases: `load_data(data_file)`, made before searching. It loads the saved file if one exists, and otherwise embeds the data with Voyage AI and saves a new database.